A magazine editor shares an office with a graphic designer. She watches him work in polished professional software while she shuffles drafts around, and she asks whether anyone has set out to build something of that caliber for people who work with words.

Nathan Baschez, founder and CEO of Lex, started from that observation. According to Anthropic's case study on Lex, he saw a gap in the market for high-quality writing tools. In his words, "The tools that writers and editors use in their workflow aren't nearly as good as those used by programmers and designers."

His answer was to envision a platform that could rival industry-standard creative tools like Adobe Photoshop, but for writing. That platform is Lex, an AI-powered writing platform that uses Claude to assist professionals, academics and creative writers.